Priya notices that jobs from her Python sandbox worker appear nested under her own "night shift" span, while a teammate's jobs, claimed from the command line, each sit at the top of a trace. She suspects that one setup is broken.

Both results match how the `anthropic.environment.work` OpenTelemetry span picks its parent. This span covers one work item in a self-hosted sandbox. With the environment worker or the work poller, the Anthropic SDK helpers that claim work items, the parent is whichever span is current in the application when the helper gets the item. If no span is current, there is no parent.

Her teammate runs this CLI command:

```
ant beta:worker poll
```

In `ant beta:worker poll`, the span is a root span. To nest work items under her own span, Priya keeps that span current when the SDK helper gets the item.